Claude Desktop v4.29.0 is the minimum app version for testing on an iPhone Duo simulator in the iOS Simulator pane of Claude Code Desktop. That pane, a public beta on macOS that shows an app running in Apple's simulator beside the conversation, has a lower minimum of its own, v1.24012.0. To get a newer version, open **Claude > Check for Updates…** and then restart the app. Xcode 27.1 or later is a separate requirement for the iPhone Duo.